Structured outputs and strict tools each carry two steps in a Messages API migration to Claude Opus 5.6. Remove nonstandard schema keywords, `nullable` among them, from output schemas and from strict tools. Also handle output that fails your schema. Both steps apply when you start from Claude Opus 5.5, 5, 4.8, 4.7, 4.6, 4.5, or 4.1, from Claude Sonnet 5.5, or from Claude Sonnet 5.